**A new lifecycle rule can fail Anthropic's bucket check**

Someone adds a lifecycle rule to a bucket used as customer-owned storage for the Claude API. Objects keep landing, yet Anthropic's daily check fails, because a changed setting of this kind fails it even while writes succeed. After the failure, expect the Admin API to keep showing `false` in `status.healthy`, usually until a later check passes. The beta organization webhook event that announces the passing check might never come, which is why nothing should be held up waiting for `external_storage.recovered`.